**Windows can't find git**

Hana, a QA tester on Windows, tries to add her team's plugin catalog. As a workaround for an earlier problem she had dropped a copy of git into her project folder, yet Claude Code still answers:

```text
Failed to clone marketplace repository: Command 'git' not found or is in an unsafe location (current directory)
```

To add a plugin marketplace, the catalog it installs plugins from, Claude Code looks for `git` on the `PATH`. A `git` found only in the current directory is one it refuses to run, which is why Hana's copy didn't help. The fix takes four steps:

1. Install Git for Windows so that `git` is on the `PATH`.
2. Open a new terminal so the updated `PATH` takes effect.
3. Check that `git --version` prints a version.
4. Run the `marketplace add` command again.